A product manager at a fitness-class startup asks the engineering team which video engine their Zoom-powered web app uses, so that she can write it into the spec. The engineers hesitate, because they never chose one.

They didn't need to. According to the HD video resolution guide in the partner-built Zoom plugin for Claude (anthropics/knowledge-work-plugins repository), Zoom's web SDK v2 picks the mode automatically, based on network and device conditions. The two options are WebRTC, the primary mode with adaptive bitrate and better congestion control, and WebAssembly, the fallback mode that uses a custom Zoom codec.

An accurate spec therefore says that the SDK decides the mode at run time. Since the choice follows the network and the device, it may differ from one viewer to another.